Mouse, keyboard and screenshot control may cover only part of a job, and Claude can be given further tools in the same Claude API request. An application might pair computer use (`computer_toolset_20260801`) with the bash tool, with the text editor tool, or with a custom tool that it defines, provided that the custom tool isn't named `computer`. The method is identical in each case. Every additional tool becomes another item beside the computer use entry in the request's `tools` array.